**Q: I'm logging tool results in a Python Agent SDK app. When Claude stops a background task, what can I pull out of the result to say which job got stopped?**

The `TaskStop` tool, which stops background tasks, returns four fields. `message` is a status message about the stop operation, `task_id` identifies the task that was stopped, and `task_type` says what type of task it was. The fourth, `command`, gives the command or description of the stopped task, and it can be `None`, so guard against that in your log line.

```python
{
    "message": str,
    "task_id": str,
    "task_type": str,
    "command": str | None,
}
```